For a month, a mushroom-foraging guide has caught declined questions in its own code and resent them by hand to a second model. Its maintainer wants the API to do that work instead.

Server-side fallback, a beta on the Claude API and on Claude Models on Google Cloud (Anthropic managed), retries a refused request on another model. It is switched on per request. The maintainer sends the beta header `server-side-fallback-2026-07-01` and also sets the `fallbacks` field on `beta/messages/create`:

```json
"fallbacks": "default"
```

The header by itself changes nothing, so a request without the field doesn't fall back. The only trigger is a refusal from a safety classifier. Coverage ends at that one request: if the guide's species-lookup tool makes its own model call, `fallbacks` doesn't carry over to that call.